**Q: Once a project is deleted, surely its history vanishes too? I don't see how I could ever confirm why the Compliance API 404s on it.**

The history survives. The Compliance API's Activity Feed, the record of events served at `GET /v1/compliance/activities`, keeps exposing a project's lifecycle events after the project itself is gone. Take the ID that returned the `not_found_error` and reconcile it against recent `claude_project_created` or `claude_project_deleted` activities.

One gap matters. If your organization's retention policy removed the project, the Activity Feed records no `claude_project_deleted` activity, so a missing delete event doesn't show that the project still exists. The reverse can also happen: the API doesn't return every project in the new projects experience, so an existing project can 404.